**My request for a Claude Tag Bundle's domains returned only 20 entries, though I'm sure we have more. Can I ask for 500 at once?**

Not in one page. List Bundle Domains, the beta Claude API organization endpoint for Claude Tag, returns 20 items per page unless you set the optional `limit` query parameter. That parameter is a number from 1 to 100, so 100 is the largest page you can request:

```
GET /v1/organizations/claude_tag/bundles/{bundle_id}/domains?limit=100
```

For anything beyond one page, take the `next_page` cursor from the response and send it as the `page` query parameter on the following request.